`recordingClient.canStartRecording()` is a method of the recording client in the Zoom Video SDK for Web that checks whether cloud recording is available. The recording guide in the partner-built Zoom plugin (anthropics/knowledge-work-plugins) advises calling it first, before starting a cloud recording, because recording must be enabled on the Zoom account.

```javascript
const recordingClient = client.getRecordingClient();

const canRecord = recordingClient.canStartRecording();

if (!canRecord) {
  console.log('Cloud recording not enabled for this session');
}
```